Taking over a self-hosted managed-agents work item from a process that was already heartbeating it needs one extra value in Anthropic's Go SDK: the most recent `last_heartbeat` that process received, supplied as `ExpectedLastHeartbeat`. More generally, code that runs its own polling loop passes the item's identifiers to the environment worker:

```go
worker.HandleItem(ctx, environments.HandleItemOptions{WorkID: work.ID, EnvironmentID: work.EnvironmentID, SessionID: work.Data.ID, EnvironmentKey: environmentKey, WorkSecret: work.Secret})
```

Such a loop iterates `environments.WorkPoller`, and `AutoStop` must be turned off for it.